About 30,000 input tokens per call stands out in the synthetic traces of the made-up Tamberwick Home support desk, where the other subagents use 1,000 to 3,000. The cause is a device log, 900 lines and roughly 50 KB, fetched each time and needed by nothing once the call is over. Because the work takes a serial number and returns a fault and a fix in one bounded call, the answer key of the anthropics/single-agent-loop-kit support-desk example gives this subagent, `diagnostics`, the verdict `as-tool`.